A subtitle-translation studio lets editors choose a Claude model from a dropdown, and its chat switches to lighter effort for punctuation fixes. One choice, Claude Fable 5, fails every time with a 400 error:

```
output_config.effort requires a model that supports per-turn effort; this model does not
```

The switch relies on per-message effort, an empty `system` message carrying `output_config.effort`, sent with the beta header `mid-conversation-output-config-2026-07-01`. Only these models accept it in beta:

- Claude Fable 5.2 and Claude Fable 5.1
- Claude Mythos 5.2 and Claude Mythos 5.1
- Claude Opus 5.6, Claude Opus 5.5 and Claude Opus 5
- Claude Sonnet 5.6 and Claude Sonnet 5.5
- Claude Haiku 5.5

Availability differs by platform, so the studio filters the dropdown for the platform it uses. On Amazon Bedrock, unsupported models and Claude Opus 5 return `Extra inputs are not permitted` instead.